`coding-standards` is the domain-knowledge skill in the `code-quality` template of the create-cowork-plugin skill, from Anthropic's knowledge-work-plugins repository. Its body lists core rules and import order, and under "Additional Resources" it points to `references/style-rules.md` for the complete style rules by language. The frontmatter includes `metadata` with a `version`:

```yaml
---
name: coding-standards
description: >
  This skill should be used when the user asks about "coding standards",
  "style guide", "naming conventions", "code formatting rules", or needs
  guidance on project-specific code quality expectations.
metadata:
  version: "0.1.0"
---
```